**Q: Ports 8080 and 8081 are taken on my host. How do I move the self-hosted Agent Proxy?**

Two environment variables control where Claude Code's self-hosted Agent Proxy listens, and it reads both at startup. `SELF_HOSTED_AGENT_PROXY_LISTEN_ADDR` sets the address of the main listener and defaults to `:8080`. `SELF_HOSTED_AGENT_PROXY_HEALTH_ADDR` sets the address of the health listener and defaults to `:8081`. Each accepts either `host:port` or just `:port`.

```bash
export SELF_HOSTED_AGENT_PROXY_LISTEN_ADDR=:9090
export SELF_HOSTED_AGENT_PROXY_HEALTH_ADDR=:9091
```

Give the two listeners different ports, because the health listener must be on another port than the main listener. The main listener also needs TLS unless its address is a loopback IP address, and the `:port` form in this example isn't one.